**Where the dice UI gets its numbers**

The MCP App on the quickstart MCP server, an interactive view that draws each die in a Claude conversation, uses structured values: sides, count, individual rolls and total. The `roll_dice` tool therefore answers a `tools/call` request with two things. One is a `content` text block such as `Rolled 4d6: [1, 3, 1, 2] total=7`. The other is machine-readable data for the view. With the params `{"name":"roll_dice","arguments":{"sides":6,"count":4}}`, that data can be:

```json
{"sides":6,"count":4,"rolls":[1,3,1,2],"total":7}
```

The result field that carries this object is `structuredContent`.